The Backstory plugin for Claude lists four tools named for records: `fetch_records`, `find_record_by_crm_id`, `preview_records`, and `top_records`. Another four carry no account, opportunity, or record term in their names: `backstory_home`, `get_engaged_people`, `get_scorecard`, and `situation_search`. Both groups are part of the 18 tools shown on the Claude marketplace page for Backstory, which connects Claude to a team's deal and account history.